While building a portfolio site, a freelance web designer collects a folder of pictures: product photos in JPEG, logos in PNG, a banner in GIF and several compressed images in WebP. He wants Claude's comments on them and is about to re-export everything to one format to be safe.

He can skip the conversion. Claude's file upload supports four image formats, which are JPEG, PNG, GIF and WebP, and his folder contains only those four. Each picture can be attached to the chat in its existing format. If a client later sends a picture in some other format, saving a copy as one of the four supported types gives him a file that Claude accepts.